**How do I get the actual files for a given Plugin version out of the Claude platform, and does the download show up anywhere afterward?**

Use Download Plugin Version Archive in the beta organization Plugins API. It sits one level below the path for a single version:

```
GET /v1/organizations/plugins/{plugin_id}/versions/{version}/content
```

The response is that version's `.zip` archive, exactly as stored. Fill in `{plugin_id}` with the Plugin and `{version}` with the version whose archive you want.

As for a record of the download, there is one case to know about. When the Plugin comes from a member's personal plugin marketplace, the download can be recorded on the Compliance API activity feed.